Before Kwame, a platform engineer, lets any add-on into his workflow, he wants to know whether it merely adds a few commands or also starts background servers and runs things automatically.

The plugin details pane in a Claude Code terminal session answers that. He opens it by running `/plugin install` with the plugin's name alone, or by pressing **Enter** on a plugin in the `/plugin` panel. The pane shows the plugin's description and can show **Will install**, a list of the commands, agents, skills, hooks, and MCP and LSP servers that the plugin adds.

That list isn't always there. A plugin from a local or custom marketplace can show `Components will be discovered at installation` instead. Since a plugin can run hooks and MCP servers, Kwame should read the pane before he installs.